The host mcp.masjidbox.com is the address that two components of one Claude plugin connect to. One component is called Masjidbox Docs, and the other carries the name Masjidbox. Both are included in the Masjidbox plugin in the Claude marketplace, a tool for finding a masjid (mosque) and for searching the docs of the Masjidbox API.